The `_YYYYMMDD` suffix on a tool `type`, as in `web_search_20260318`, marks the version of most Anthropic-provided tools on the Claude API. Anthropic issues a new dated version when the tool's behavior, its schema or its model support changes. Earlier versions stay available, which keeps existing integrations working. The set of supported models differs from tool to tool and from version to version, and the Models API lets code check whether a model accepts web search or code execution.